`workflow_run.*` is the name of an event family in Claude Managed Agents, with the asterisk standing for the individual events in it. These events belong to workflow runs, the background runs in which an agent operates many agents in phases under the dynamic workflows feature. Dynamic workflows are enabled on the agent with `workflows: {type: "enabled"}` in the `multiagent` configuration.